With one pull request out for review, Hannah is eager to begin the next ticket in her game studio's tools repository. Her habit is to switch branches in the same folder and close the laptop lid whenever she walks to a meeting.

Both habits clash with a Claude Code watch, the ongoing work that Claude does on a pull request after `/ship`'s review or when you type `/steward`. The watch runs in her session, so she needs to keep that session open, the computer awake, and the pull request's branch checked out. Checking out another branch ends the watch.

Claude also edits files in the same checkout that Hannah uses. To start the next ticket, she works in another folder, such as a second clone of the repository, and opens another Claude Code session there while the first one keeps tending the pull request.